**Not approved status for a Linked billing app**

**Not approved** means that Anthropic reviewed a Linked billing app, or a change to one, and didn't approve it. In the Claude Platform OAuth beta, the developer then can't publish the app again in the Claude Console, and editing it doesn't start a new review. Another review has to be requested from Anthropic support. If the rejection was for a change to a live app, that change stays in effect and only test users can make new connections.